Parallel subagents shorten a Claude API agent's task when its subtasks are independent but currently run one after another. Each subagent gets its own model and its own effort setting, and they work side by side. The price of this can be a higher bill, since every subagent reads its own context. Requests sent together also don't share a prompt cache.